A video game studio keeps internal tooling in Python, TypeScript and Go, and its developers have been assembling raw HTTP calls to manage the machine identities their pipelines use with Claude. The Claude SDKs and the `ant` CLI already expose these Workload Identity Federation (WIF) endpoints of the Admin API. They cover service accounts (non-human identities), issuers (registered OIDC identity providers) and rules (bindings from an issuer to a service account).

In the Python SDK the names are `client.organization.service_accounts`, `client.organization.federation.issuers` and `client.organization.federation.rules`. TypeScript spells the first one `client.organization.serviceAccounts`. Go and C# use `client.Organization.ServiceAccounts`, `client.Organization.Federation.Issuers` and `client.Organization.Federation.Rules`.

For shell scripts, the CLI offers `ant organization:service-accounts`, `ant organization:federation:issuers` and `ant organization:federation:rules`. All of these calls need an access token with the `org:admin` scope.